**Why a laptop's refresh token died after a phone login**

A refresh token that suddenly fails on someone's laptop may have been ended by that person's later login to the app on a phone. With signing in with Claude (Beta Service), the older refresh token stops at the moment the new sign-in's code is exchanged, while the older access token lasts up to a few minutes more. The behavior has two conditions that both sign-ins must meet: each used only sign-in scopes, and each included `offline_access`.